The admin of a wedding-planning assistant doesn't write code. She sees an abandoned Google Cloud bucket entry in the Claude Console, left half-finished by a former teammate, and asks whether an engineer has to script its removal.

She can remove it with a click. The entry is a storage destination: Anthropic's record of a Google Cloud Storage bucket registered for customer-owned storage, part of Enterprise Frontier Safeguards (beta) on Claude Platform. When a destination shows **Needs setup** or **Ready**, she finds its row under **Storage destinations**, opens the row menu, and selects **Delete**.

The bucket isn't deleted with it. Both the bucket and Anthropic's grants stay in the Google Cloud project. The option also has a limit: once a workspace has been saved or created with the bucket selected, the storage destination can't be deleted.